Archiving a store of MCP server credentials in Claude Managed Agents (beta) takes one call with one value, the ID of that store, which is called a vault. The operation belongs to the `vaults` namespace of the PHP SDK, the same one that offers `create`, and not to the nested `vaults->credentials` namespace. Its name is `archive`:

```php
$vault = $client->beta->vaults->create(
    displayName: 'Alice',
    metadata: ['external_user_id' => 'usr_abc123'],
);

$client->beta->vaults->archive($vault->id);
```